Anyone building a query string by hand for the Claude Enterprise Spend Limits API has to decide how to express several values for one filter. Each value gets its own copy of the parameter name with `[]` attached, and the copies are joined with `&`. Two user IDs therefore produce two entries:

```text
user_ids[]=user_01JkLmNoPq&user_ids[]=user_01AbCdEfGh
```

This serialization of list parameters is called bracket notation.